`workflow_run.status_ended` and `session.status_idle` together tell a Claude Managed Agents (beta) client that work involving workflow runs is finished. A workflow run executes a program the agent wrote to run many agents. First, each run you saw created must have sent its `workflow_run.status_ended`. Second, a `session.status_idle` with `stop_reason` `end_turn` must arrive after that, and your own request, such as an interrupt, must not have caused it. An idle status by itself proves nothing about completion.